**I installed plugins into the seed and set `CLAUDE_CODE_PLUGIN_SEED_DIR`, which I thought was everything. Nothing loads. What did I skip?**

Enabling them. A seed, the plugins directory pre-populated at build time, doesn't switch its plugins on. Add every plugin you want loaded to `enabledPlugins`, either in managed settings or in the repository's `.claude/settings.json`:

```json
{
  "enabledPlugins": {
    "code-formatter@your-marketplace": true
  }
}
```

Then verify inside the image by running Claude Code as `claude -p` with `--output-format stream-json --verbose`. Look at the `plugins` list in the `init` event. Each loaded plugin has a `path`, and for a working seed that path sits under the seed directory, for example `/opt/claude-seed/cache/your-marketplace/code-formatter/1.0.0`.